**How to send a user message to a Claude Managed Agents session in Java**

A session is a running instance of an agent in Claude Managed Agents, a beta API that the Anthropic Java SDK exposes under `client.beta()`. Your code talks to a session by sending events, and a user message is one kind of event. These steps assume an initialized `client` and a `session` returned by `client.beta().sessions().create(...)`.

**1. Import the two classes.** Both live in the package `com.anthropic.models.beta.sessions.events`.

```java
import com.anthropic.models.beta.sessions.events.BetaManagedAgentsUserMessageEventParams;
import com.anthropic.models.beta.sessions.events.EventSendParams;
```

**2. Open the event stream if you want to read what happens next.** The session reports its activity over a server-sent events (SSE) stream. That stream carries only the events that take place once it is open, so it has to be opened ahead of the send. This ordering is called the stream-first pattern.

**3. Build the message and send it.** `BetaManagedAgentsUserMessageEventParams` holds the text, added with `addTextContent`. `EventSendParams` wraps the event through `addEvent`. The `send` method takes the session ID first and the wrapper second.

```java
try (var stream = client.beta().sessions().events().streamStreaming(session.id())) {
    client.beta().sessions().events().send(session.id(), EventSendParams.builder()
        .addEvent(BetaManagedAgentsUserMessageEventParams.builder()
            .addTextContent("Review the auth module")
            .build())
        .build());

    for (var event : stream) {
        if (event.isAgentMessage()) {
            event.asAgentMessage().content().forEach(block ->
                block.text().ifPresent(textBlock -> System.out.print(textBlock.text())));
        }
    }
}
```

The direct `for` loop over `stream` requires Java SDK 3.3.0 or later. This loop prints agent messages and handles no other event type.